**`cloud_credential_error`**

`cloud_credential_error` is the structured error code for a failure to load AWS or Google Cloud credentials. It appears in Claude Code's non-interactive mode, started with `-p`, and in the Agent SDK. The matching messages are `API Error: Could not load AWS credentials` and `API Error: Could not load Google Cloud credentials`. Before v2.1.267, the structured code for the same failure was `server_error` or `unknown`, and the message showed only the detail text after `API Error:`.